**`chat_cowork_unified_metrics` in Get Plugin Usage**

`chat_cowork_unified_metrics` is an optional object on rows from the Claude API's Get Plugin Usage endpoint (`/v1/organizations/analytics/plugins`). It covers plugin use recorded while members had Chat and Cowork unified, meaning Cowork's features inside claude.ai chat, turned on. Its field `distinct_session_plugin_used_count` is the same measure as the one in `cowork_metrics`: distinct sessions in which the plugin was invoked. The count is null on aggregated rows, or in date-range mode, where it cannot be computed. Where Chat and Cowork unified is not available, the response omits the object.